**Code review: trimming thinking blocks before returning tool results**

*Change under review:* a Python helper in an agent that calls Claude Haiku 4.5 through the Claude API with thinking and tools. It runs over the assistant turn before the `tool_result` is posted. The predicate `is_thinking` is the application's own function.

```python
def shrink_assistant_turn(blocks, is_thinking):
    return [b for b in blocks if not is_thinking(b)]
```

*Review comments:*

This filter should not run in the middle of a tool use cycle. A request that posts tool results is meant to contain every block of the preceding turn plus the `tool_result`. That includes the thinking block, the reasoning Claude generated alongside the tool request. Send it whole, unedited and with its signature. The signature matters because the API relies on cryptographic signatures to check that a thinking block is authentic.

The author notes that Claude Haiku 4.5 strips previous thinking blocks. That is true, but stripping does not apply yet at this stage. On such a model, the thinking that accompanies a tool request stays in the input with its result and counts toward the context window until the next user turn.

The helper is also unnecessary afterward. Once the cycle has finished and a new `user` turn is added, the old thinking block no longer needs to remain, and on Claude Haiku 4.5 the API discards it automatically when it is passed back. If the agent later moves to a model that keeps previous thinking, such as Claude Sonnet 4.6, the block would stay unless removed with thinking block clearing, a context editing strategy.

*Requested change:* delete the helper and pass the assistant turn back as received.